**Q: Someone told me AirOps covers Reddit. True?**

True, by AirOps' own account. The company says the AirOps AI Marketing Platform helps users engage key communities, and it names three kinds of places to participate in: forums, Reddit, and review sites. AirOps gives two purposes for taking part there. One is to influence buyer journeys, and the other is to influence AI citations. Community engagement is one of four capabilities that AirOps lists for the Claude-powered platform on the Claude Marketplace; the others concern content programs, third-party placements, and influential voices and channels.